A CNC programmer keeps all of the shop's speeds and feeds in Autodesk Fusion and does not want to retype them into a table. Claude for Manufacturing accepts either form. Cutting data in the plant profile is either the material table, with SFM and chip load by material and tool class, or a named Fusion tool library. When the plant keeps its data in Fusion, the profile records this instead of the table:

```markdown
Fusion tool library: <name>
```

The programmer supplies the library's name in place of `<name>`. If a plant provides neither the table nor a named library, hours derived in Fusion run on library defaults. The `quote-build` skill treats those hours as first-principles and labels them that way.